An engineer at a game studio keeps Claude's reply as untyped JSON in her Rust tool, yet she still needs to tell one kind of piece from another. Her code has nested `match` statements in several places, each handling the case where the label is missing.

The Rust Model Context Protocol (MCP) client tutorial also keeps Messages API content blocks as raw `serde_json::Value`s, so that they can be returned to the API unchanged. It reads a block's kind with one small helper, `block_type`:

```rust
fn block_type(block: &Value) -> &str {
    block
        .get("type")
        .and_then(Value::as_str)
        .unwrap_or_default()
}
```

The chain looks up the `type` key, converts it to a string slice, and falls back to the default. A block without a `type` therefore yields an empty string. She can replace each nested `match` with a call to `block_type` and compare the returned `&str`.